Priya, a freelance web developer, scaffolded a new TypeScript agent project, and her editor now shows red underlines that say types don't match. She wonders whether the setup skipped a check.

It didn't. She created the project with `/new-sdk-app`, the command in the Agent SDK Development Plugin (agent-sdk-dev, in the anthropics/claude-plugins-official repository) that builds Claude Agent SDK applications, and that command runs type checking automatically. For type errors that persist after creation, the plugin's README gives two things to look at. First, confirm that the project uses the latest Claude Agent SDK version. Second, verify that `tsconfig.json`, the TypeScript configuration file, matches the SDK's requirements.

To recheck types as she works, Priya can run the command the README recommends using regularly:

```bash
npx tsc --noEmit
```